**`frontend-design` skill: path and repository**

The `frontend-design` skill's complete definition is stored on GitHub in the `anthropics/claude-code` repository, at this path:

```text
plugins/frontend-design/skills/frontend-design/SKILL.md
```

It works as an additional reference for developers who use `<frontend_aesthetics>`, the sample system prompt snippet that Anthropic provides to encourage distinctive front ends from models such as Claude Opus 4.5 and Claude Opus 4.6.